**Q: I saw an MCP OAuth request where the `client_id` was a URL. What's going on there?**

That is how CIMD, short for Client ID Metadata Document, identifies a client. As the auth reference in Anthropic's `build-mcp-server` skill explains it, the MCP host publishes its client metadata at an HTTPS URL and then uses that same URL as its `client_id`. Your authorization server fetches the document, validates it, and proceeds with the auth-code flow. No registration endpoint is involved, and the server keeps no stored client records. MCP spec 2025-11-25 promoted CIMD to SHOULD, which made it the preferred method.